**New analyst here. Which parts of a slide does Claude check for old numbers when it runs deck-refresh?**

The deck-refresh skill in Anthropic's financial-services repository gives Claude a list of places where numbers hide. Text boxes are the obvious one, followed by table cells. Charts hold numbers in two ways: in their data labels and axis labels, and in the chart source data, meaning the values that drive the bars as opposed to the labels on them. Footnotes, source lines and small print are also on the list. Speaker notes come last and carry a condition, since they are included if the user cares about those.